**The goal on the water tracker widget Claude made for my iPhone is wrong. Where do I edit it?**

Ask Claude to do it. Go back to the chat where you made the widget and say what you want, for example, "Set the goal to 10." Alternatively, open the widget in Artifacts in the Claude app and type the change in the box at the bottom, which starts a new chat. If a widget fails to load, you may see "Fix with Claude." Changing a widget counts toward your plan's usage limits. Custom widgets in Claude for iOS are in beta on Pro, Max, and Ultra.